A backend developer has an MCP (Model Context Protocol) server connected to Claude Code, and one of its tools posts notes to his team's tracker. He wants a hook to post such a note automatically, so he wrote a shell script that reimplements what the tool already does. Now he has two copies of the logic to maintain.

Claude Code 2.1.118 (April 23, 2026) removed the need for that detour by letting hooks invoke MCP tools directly. The hook type for this is `mcp_tool`, declared in the hook's definition:

```text
type: "mcp_tool"
```

He can retire the script and define the hook with this type so that it calls the server's existing tool. Running `claude --version` tells him whether his installation is at 2.1.118 or later, where the type became available.